**Delivering a skill-built document to the end user**

Before a user can open a document that Claude made with an Agent Skill (a loadable bundle of task instructions and files, such as `docx`), the application has to fetch it, because the file was written inside the execution container. Retrieval takes two steps. First, read the file's ID from the Claude Messages API response, which has one per generated file. Second, request the content from the Files API with `client.files.download(file_id)` in the SDK or with this HTTP call:

```
GET /v1/files/{id}/content
```